**Does the AI really adjust to its audience?**

An explanation can appear tailored when only the words have been swapped. To find out whether Claude or a different AI assistant truly changes its approach, request one response that covers a familiar topic three times over. The readers are a new hire in onboarding, a prospective business partner, and a customer with no knowledge of the service. Compare the versions for a real change of audience as opposed to new vocabulary alone. This check is called a versatility test.